**"One connector, two registrations"**

"One connector, two registrations" is a rule in `connector-neutrality.md`, part of Anthropic's small-business plugin. A connector can appear twice: once as the business owner's own entry and once as the plugin's manifest copy, named `small-business:<manifest key>`, whose tools carry the prefix `mcp__plugin_small-business_`. The plugin tells Claude to call whichever entry is authorized, and the owner's entry if both are. When the plugin copy refuses a call while the owner's entry is live, the connector does not count as "not connected", so Claude should neither take a skill's degradation path nor ask for exports.